The MXC backend of the Anthropic Sandbox Runtime (srt), an experimental Windows backend selected with `windows.backend: 'mxc'`, seals the environment of the child process. A sandboxed command gets a fixed set of Windows variables, the proxy settings and srt's own variables. It never gets the user's profile environment. This is listed among the backend's known limitations.